**Briefing: the Qlane plugin for Claude**

Qlane is a plugin listed in the Claude marketplace. Its listing describes it as "AI QA that runs your app in a browser on every pull request." QA here stands for quality assurance, the work of checking that software behaves as intended, and a pull request is a proposed set of code changes submitted for review. According to the listing, the plugin gives a developer three abilities: setting up a test target, reading what Qlane found on a pull request, and planning tests for a local diff, meaning the changes in a working copy.

Those three abilities line up with the three components that the plugin includes:

- `setup-env` corresponds to setting up a test target.
- `bugs` corresponds to reading the findings on a pull request.
- `test-local-changes` corresponds to planning tests for a local diff.

The `setup-env` component prepares a repository for Qlane testing. It looks for the Qlane project that belongs to the repository and creates one if needed. It then creates a test target, or fixes an existing one. The target's variables and test credentials are entered by the developer, and `setup-env` has the developer do so on a Qlane page.